**Q: Exact tool names for the PubMatic connector?**

The PubMatic listing in the Claude marketplace names four tools:

- `deal_management`
- `deal_troubleshooting`
- `publisher_reporting`
- `sites_and_adtags`

They belong to the PubMatic MCP connector, which connects a PubMatic account to Claude so that you can run reporting, troubleshoot and manage deals, and configure inventory through conversational prompts. Seeing a tool named on the listing does not guarantee that it will appear for you. Available tools depend on your PubMatic account type, and the connector shows only those that your authenticated account is entitled to.